A freelance consultant named Greta looks after product listings for several clients: a bike shop, a tea importer and a stationery brand. When she sits down to work, her first two questions are always which client's account she is in and which kind of job she is doing.

In Google Merchant Center by Markifact, a plugin listed in the Claude marketplace, the skill called `google-merchant-center` is the entry point for any Google Merchant Center task run through Markifact. It handles both of Greta's questions. It is used to pick the Merchant Center account, and it is used to find the right specialised skill for the job, for example the ones for disapprovals, for products, or for promotions and shipping. Starting there, she selects the tea importer's account and is pointed to the skill that matches her task.